**Does `/v1/chat/completions` on the Claude API come with its own special rate limits?**

The limits that apply are Anthropic's standard ones for the `/v1/messages` endpoint. When you send Chat Completions requests to Claude through the OpenAI SDK compatibility layer, plan throughput from those Messages limits. Response headers help you track usage: `x-ratelimit-remaining-requests`, `x-ratelimit-remaining-tokens`, `x-ratelimit-reset-requests`, `x-ratelimit-reset-tokens` and `retry-after` are fully supported. Two OpenAI headers are not returned, `x-ratelimit-limit-requests` and `x-ratelimit-limit-tokens`. The request limit appears in `x-ratelimit-requests` and the token limit in `x-ratelimit-tokens` instead.